Claude may stay silent in an old Slack thread, or in a channel that has **Respond automatically** turned on, until someone mentions it. Members might find they have to allow their personal connectors in a channel once more, and a paused routine (a scheduled or run-once task) might have to be set up anew. Unpushed work on a self-hosted runner may be gone. Each of these can follow when a session is deleted for inactivity by Claude Tag's Enterprise plan setting, **Retention period for Claude Tag sessions**.